# When to change the span content limit

The span content limit sets how much prompt and response content each OpenTelemetry span holds in the Claude API's Full content mode, and it defaults to 0.75 MB. Raise or remove it if your observability platform accepts larger payloads and you want long prompts and responses kept whole. A full 1M-token context window needs about 4 MB. Lower it if the platform, or a proxy in front of the platform, rejects large requests.